# Anatomy of a minimal inference policy for Claude Platform on AWS

Claude Platform on AWS is the Anthropic-operated Claude API that customers reach through an AWS account. Its permissions are written in ordinary AWS IAM policy syntax, which grants or denies particular API actions on particular workspaces. Action names follow the pattern `aws-external-anthropic:<Action>`. The prefix is the IAM action namespace, and the same string is the SigV4 service name used in request signing.

A custom policy for real-time inference with SigV4 sorts its actions by the resource they need.

```json
[
  {
    "Effect": "Allow",
    "Action": [
      "aws-external-anthropic:CreateInference",
      "aws-external-anthropic:CountTokens",
      "aws-external-anthropic:GetModel",
      "aws-external-anthropic:ListModels",
      "aws-external-anthropic:GetWorkspace"
    ],
    "Resource": "arn:aws:aws-external-anthropic:*:*:workspace/*"
  },
  {
    "Effect": "Allow",
    "Action": ["aws-external-anthropic:ListWorkspaces", "sts:TagGetWebIdentityToken"],
    "Resource": "*"
  }
]
```

The first statement targets workspaces, and its ARN matches them with wildcards. The second uses `"*"` because `ListWorkspaces` is account-scoped, so a workspace ARN on it would have no effect. A principal that authenticates with an API key needs `aws-external-anthropic:CallWithBearerToken` too. That action belongs to the authentication layer, has no route and binds to no workspace ARN, so it joins `ListWorkspaces` in the second statement.

These two statements are not yet a working policy. A third Allow on `"*"` must grant `sts:GetWebIdentityToken`. The platform's gateway calls AWS STS as the requesting principal, receives a JWT and forwards it to Anthropic, which is why a custom policy needs both STS actions. Principals with administrator access, or with the `AnthropicFullAccess`, `AnthropicLimitedAccess` or `AnthropicReadOnlyAccess` managed policy, hold both already.